New objects continuing to land in a bucket is the sign that customers with their own Enterprise Frontier Safeguards (EFS) bucket should watch, at their platform's request. Such a customer usually isn't the one notified when the bucket fails its daily check or when a key is revoked or disabled. The repair happens in the customer's cloud account, so the platform must tell whoever holds the key or bucket. What normally alerts the platform's organization is an email from Anthropic, which it shouldn't count on alone.